An internal-tools developer at a university is building a dropdown in which staff pick a department label for a Claude project. She needs the choices that belong to the label category, and she wonders whether entries typed with capitals, such as "Zoology", will sort ahead of entries typed without, such as "astronomy".

The category is a project tag key, and each tag key has a list of values. In the Claude API's beta Organization endpoints, this request lists them:

```
GET /v1/organizations/apps/project_tag_keys/{project_tag_key_id}/values
```

The values come back ordered by their lower-case form. Capital letters therefore do not affect placement: "astronomy" precedes "Zoology", because the comparison is between "astronomy" and "zoology". She supplies the key's ID as `project_tag_key_id` and can show the results in the order she receives them.